A technical writer named Yuki put her skill instructions and some project notes at the top level of her Claude Code plugin folder. Validation raised no complaint about the skill file, which she knows is unfinished, but it did warn about the notes file.

Both results are expected from `claude plugin validate`. Two files at the plugin root are not read when the command runs against a plugin directory:

```bash
claude plugin validate ./my-plugin
```

* A `SKILL.md` at the plugin root isn't checked, so a passing verdict says nothing about its contents.
* A `CLAUDE.md` at the plugin root isn't read either, and in a plugin run Claude Code warns about it.

If Yuki adds `--strict`, which treats warnings as errors, a warning fails the run.